A bookshop owner has just approved eight posts and expects the graphics to start, but first she is asked a question about numbers. The social-content-engine skill in Anthropic's small-business plugin tells Claude to present a pre-flight Canva budget at Step 4: rows times candidates, the resulting number of designs and the approximate API calls, followed by a request to proceed at the default of 3 candidates per row. The gotchas file's example reads:

```
Step 4: "8 Canva rows × 3 candidates = 24 designs, ~120 API calls.
Proceed at default 3 candidates per row?"
```

The file puts Canva's cap at 100 requests per minute per token and each design at about 5 calls. Without a budget, the owner can hit quota mid-campaign (`RATE_LIMIT_EXCEEDED`) with no clear recovery path.